**Whose model counts when Managed Agents decides if `system.message` is allowed?**

*Before I add system context mid-session, which model do I need to compare with the supported list?*

Compare the agent's primary model, and only that one. Claude Managed Agents (beta) checks support for `system.message` events, which append system-level context for the current and later turns, against the primary model alone.

As an example, an agent whose primary model is Claude Opus 4.8 passes, since Claude Opus 4.8 and later are supported. An agent with Claude Sonnet 5 as its primary model does not qualify, because Claude Sonnet 5 lacks support. Among Sonnet models, the primary model has to be Claude Sonnet 5.5 or later.